The Claude API organization that created a user profile is the place to generate its enrollment link when your traffic runs on a Microsoft Foundry deployment hosted on Anthropic. The enrollment link is what an end customer opens to reach Anthropic's Verification Portal. It has to come from that organization because `POST /v1/user_profiles/{id}/action_urls` is not available on Microsoft Foundry.